Four is the ceiling on the number of points at which a Claude Messages API prompt can be marked for caching. Going beyond one mark helps when parts of the prompt update on different schedules (stable tools, daily context), when the developer wants precise say over cached content, or when a conversation's newest mark would land 20 or more blocks after the most recent cache write. Claude prompt caching names these marks cache breakpoints, and each is set with `cache_control`.